An engineering manager at a travel company is tidying up old keys and wants to know, for each one, whether a person or a service account made it, and exactly which one. Her developer asks how the Claude API describes a creator.

The Claude API's organization API key reference defines the `APIKeyCreatedBy` object, which identifies the actor that created the object. It has two fields:

```
APIKeyCreatedBy object
  type: "service_account" or "user"
  id: string
```

The `type` field gives the type of the actor that created the object, and it is either `"service_account"` or `"user"`. The `id` field is a string holding that actor's ID. Together they answer both of her questions: `type` says what kind of actor did the creating, and `id` says which one. The developer's code needs two branches on `type` and treats `id` as a string.